**Authorization in the Model Context Protocol**

Authorization in the Model Context Protocol (MCP) secures access to the sensitive resources and operations that an MCP server exposes. When a server handles user data or administrative actions, authorization lets only permitted users reach its endpoints. In protocol version 2026-07-28, MCP authorization follows OAuth 2.1 and works with any authorization or identity system that meets its requirements. The OAuth flow is meant for servers on HTTP-based transports.